**Team conventions: context hygiene for agents on preserved-thinking models**

These rules govern our Claude API agents on Claude Fable 5.1 and Sonnet 5.5. Both models have preserved thinking, under which a `thinking` block remains valid only if the conversation sent ahead of it matches what its `signature` recorded.

**Rule 1. Sent content stays sent.**
Do not take anything out of an earlier turn once the API has received it. We have three standing examples: a reminder added for one turn and stripped on the next, an old tool result shortened later to save space, and media that a size cap discards. Each removal invalidates the thinking blocks that follow it.

**Rule 2. The API shrinks long conversations; our client does not.**
Threshold compaction and context editing performed by the Claude API are never treated as edits, because the comparison is made against the conversation as we sent it. Compacting or truncating in our own code rewrites earlier turns and breaks the match.

**Rule 3. Report results by conversation.**
A pull request that claims to fix a break states how many conversations broke before and after, and the turn at which each break began. The share of requests that passed is not accepted as evidence, since the quantity we care about is conversations that keep their reasoning.

**Rule 4. One change per round.**
For projects that have an eval, run fixes through the `/claude-api` `hillclimb` subcommand and set the drop count as the metric. A round consists of a single change and a measurement, followed by a decision to keep or revert it.